**`web_search_tool_result` content block**

`web_search_tool_result` is a content block type in a beta Claude Messages API response (`POST /v1/messages`) that reports the outcome of a web search tool call. It holds a `tool_use_id` string, an optional `caller`, and a `content` field. The `content` field takes one of two forms: an array of `web_search_result` blocks, or one `web_search_tool_result_error` object. A client has to be ready for both. The error form looks like this:

```json
{
  "type": "web_search_tool_result",
  "tool_use_id": "...",
  "content": {
    "type": "web_search_tool_result_error",
    "error_code": "unavailable"
  }
}
```